A static-site publishing product lets writers ask Claude to fix their articles. In the current version, the app pastes a whole Markdown file into the prompt, asks for a rewritten copy and overwrites the original. The developer would prefer Claude to open files, add new ones and make changes by itself.

That is the job of the Anthropic-provided text editor tool on the Claude API, intended for when Claude needs to read or edit files. With it, Claude views, creates and edits files. The tool is client-side, which means Anthropic defines its name and schema but the developer's own implementation performs each file operation. In this product, the app's code receives Claude's calls and applies them to the writers' articles. A reference implementation from Anthropic is available as a starting point.